Two places show as free on a veterinary clinic's Claude Team plan, but when the practice manager tries to bring in a new receptionist, the "Add member" button is unavailable. Months ago she invited two temporary staff who never responded.

Those old invitations explain the mismatch. On a Claude Team plan, pending invitations count toward the organization's seat limit, so they can block "Add member" even while seats appear to be available. Members set to "No seat assigned" are treated differently and do not count toward the limit.

The manager has two ways forward. She can revoke the pending invitations that won't be accepted, such as those two. Otherwise, additional seats can be purchased, which an Owner or Primary Owner does under Organization settings > Organization and access.